Project instructions describe how Claude should behave and respond within a classic Claude project. They are added in the project knowledge base: click "Set project instructions," write the guidance, and click "Save instructions." After they are saved, Claude uses the instructions for all the chats within that project.